Web tools switched off, plus tool calls that can stop for approval: that combination for a Claude Managed Agents (beta) agent is expressed in Java as a single toolset object. The approval behavior is the `auto` policy (Java SDK 2.63.0 or newer), and the web tools being disabled are `web_fetch` and `web_search`. All of it hangs on `BetaManagedAgentsAgentToolset20260401Params`, attached here with `.addTool(...)` on the `AgentCreateParams` builder.

```java
.addTool(BetaManagedAgentsAgentToolset20260401Params.builder()
    .defaultConfig(BetaManagedAgentsAgentToolsetDefaultConfigParams.builder()
        .permissionPolicy(BetaManagedAgentsAutoPolicy.builder().build())
        .build())
    .addConfig(BetaManagedAgentsWebFetchToolConfigParams.builder().enabled(false).build())
    .addConfig(BetaManagedAgentsWebSearchToolConfigParams.builder().enabled(false).build())
    .build())
```

Paused calls get `deny` when nobody is watching. Never approve them all indiscriminately.